**Q: I remember reading that core Managed Agents isn't HIPAA eligible, but the outcome grader runs in its own context window. Doesn't that put it in a different category?**

It doesn't. The grader's separate context window exists so that its evaluation isn't influenced by the main agent's implementation choices. It has no bearing on data handling status.

Claude Managed Agents is not eligible for HIPAA, and that status applies to all Managed Agents sub-features. Outcomes is one of those sub-features: you describe the end result, supply a rubric, and the agent iterates while a grader scores the work. Outcomes, currently in beta, is therefore not eligible for HIPAA either. The endpoints under these terms are `/v1/agents`, `/v1/sessions` and `/v1/environments`.